JSON key order is part of what Resumable Messages (beta, Claude API) expects to stay constant on a resuming request, the request that continues a stopped turn with a token. The requirement covers the keys in `tools` and in `output_config`. Some databases and JSON libraries rearrange keys, and a request that has passed through one of them can return `resumption_request_changed`.